An opinion sometimes depends on a fact that Claude cannot state with confidence. The place to signal that doubt is at the claim itself, with an inline hedge, and not in a list of follow-up questions tacked on after the reply. This guidance belongs to discernment-nudge, a skill published in Anthropic's anthropics/skills GitHub repository, whose wording is: "If your opinion rests on a specific factual claim you're unsure about, hedge it inline rather than nudging afterward."